**Decision guide: choosing where to look when Claude Desktop on 3P doesn't work after installation**

Claude Desktop on third-party (3P) reveals the kind of problem it has through the screen or message that it shows. An administrator should begin with that screen or message, because each symptom points to a different place.

**The standard claude.ai sign-in screen appears.** On a device that has a profile or a local configuration, the home screen is the expected result. The sign-in screen in its place means that the app never read the configuration.

**A configuration error appears.** Here the app did read the configuration, but it can't use what it found. Two places help with the investigation: the **Help → Troubleshooting** menu and the application log. The log's location depends on the operating system:

| Platform | Application log |
|---|---|
| macOS | `~/Library/Logs/Claude-3p/main.log` |
| Windows | `%LOCALAPPDATA%\Claude-3p\Logs\main.log` |
| Linux | `~/.config/Claude-3p/logs/main.log` |

**The app opens normally, but chats, tasks, and Code sessions fail to start.** This symptom has two suspects. The first is a failed download. Whenever a device lacks the versions that the app needs, Claude Desktop fetches two components from `downloads.claude.ai`: the VM workspace bundle and the Claude CLI binary, which is the agent helper. The second suspect is the endpoint security software running on the device. Check both.

The distinction between the first two symptoms decides the next question. With the sign-in screen, ask why the configuration went unread. With a configuration error, ask which part of the configuration the app rejected.